`Channel member edits` is a setting of Claude Tag, Claude working in a team's Slack. With it set to `Block`, ordinary members lose both of their ways to change `How Claude participates`, the choice used to quiet Claude Tag in a channel. Claude Tag declines when anyone asks for the change in Slack, and channel members can't make it on the channel's Configure page. One exception remains: a channel manager assigned to that channel can still change it on the Configure page.